# How to take a draft from the clinical-trial-protocol skill toward a clinical study

A protocol generated with the clinical-trial-protocol skill, found in the anthropics/healthcare GitHub repository, is preliminary. The skill describes clinical trial protocols as "complex, high-stakes documents requiring expertise across multiple disciplines". It calls consultation with clinical trial experts, biostatisticians and regulatory affairs specialists essential before clinical study planning proceeds.

The skill marks seven items as required before going ahead with a study. They are grouped here by who is involved.

**Statistical review**
- Have a biostatistician review the protocol and validate the sample size.

**Regulatory and IRB steps**
- Hold an FDA Pre-Submission meeting. For a medical device this is a Q-Submission, and for a drug it is a Pre-IND.
- Obtain IRB review and approval.

**Expert and legal input**
- Engage clinical experts and regulatory consultants.
- Arrange legal review of both the protocol and the informed consent.
- Gather review and input from site investigators.

**Sponsor work**
- Have the sponsor complete every item marked [TBD] in the protocol.

The name of the FDA meeting is the one entry that the skill splits by intervention type. A team that drafted a device protocol prepares for a Q-Submission, while a team that drafted a drug protocol prepares for a Pre-IND. The other six items are listed without any distinction between devices and drugs.